Port 8080 is the default for the Express server in the Zoom plugin's Server-to-Server OAuth Redis example, overridable through the `PORT` environment variable (`process.env.PORT || 8080`). Requests to `/api/users` and `/api/meetings` pass through `tokenCheck`, the middleware that supplies the Zoom access token, before reaching their routers, as in `app.use('/api/users', tokenCheck, require('./routes/api/users'))`. Loading `dotenv`, connecting with `redis.connect()` at startup and enabling `express.json()` happen in the same file, the example's `index.js`.